Membership in the `modelcontextprotocol` GitHub organization is what allows a person to open pull requests on the Model Context Protocol (MCP) specification repository. Non-members cannot open them there. People become members by being active on issues or in MCP's working groups and interest groups. The Member role on the contributor ladder lists the requirements and says who sponsors a new member. Once admitted, members submit their changes by following the repository's CONTRIBUTING.md.